Kenji's startup check aborts his agent with "not signed in" on a server that reaches Claude through a cloud provider. He had written the check to fail whenever the session reported that it had no key.

The check misreads a value from the TypeScript Claude Agent SDK. The `SDKSystemMessage` init message carries `apiKeySource`, which reports where the session's API key came from. The value `none` means that no API key is in use and the session authenticates another way, for example with a claude.ai login, a bearer token or a cloud provider.

```typescript
function describeAuth(source: ApiKeySource) {
  return source === "none"
    ? "No API key; authenticated another way"
    : `API key from ${source}`;
}
```

Kenji should accept `none` as one of the four values that Claude Code reports. The other three, `ANTHROPIC_API_KEY`, `apiKeyHelper` and `/login managed key`, each identify a key in use.